**Limiting what users add to Claude Desktop on 3P**

An administrator of Claude Desktop on third-party (3P) who wants to keep users from adding local MCP servers in Settings turns `isLocalDevMcpEnabled` to `false` in the managed configuration. Stopping users from adding or using marketplaces of their own in the app takes `userPluginMarketplacesEnabled` set to `false`. Skill creation is governed by `skillCreationEnabled`, and plugin uploads by `userPluginUploadsEnabled`, in the same way. Because all four keys start at `true`, none of these four restrictions is in effect until the administrator changes the matching key.